# Worked Example: From a Quiet Month to Drafted Messages

Suppose an owner using Anthropic's Small Business plugin says, "sales has gone quiet, get something moving." The request is for new business in general, not a single email or a standalone list, so it fits the `grow-pipeline` skill. That skill reads the market, ranks named prospects with a reason for each, writes outreach in the owner's voice, and logs every touch. This example follows its two middle steps.

**Step 2, the list.** The `lead-finder` skill does not ask the owner to describe an ideal customer in the abstract. It derives the profile from who actually pays, using the real customer base from QuickBooks, HubSpot or an uploaded CSV together with the market read. The owner gets one pass to correct that profile, perhaps excluding companies under 10 employees, and then the list is built. It holds 40 to 60 ranked companies. Each has a named person, a reason to call and a fit-signal-reachability score, and inferred contacts are marked as inferred.

The owner approves the list before any copy exists. Asked separately about writing it into HubSpot, with the number of contacts and companies stated, the owner in this example declines and keeps the XLSX, which is the deliverable.

**Step 3, the copy.** The `outreach-composer` skill works from the approved list and the shared voice profile, which captures how the owner writes. This owner has none yet, so one is built from 15 to 30 of their own sent messages before a word is drafted. Each prospect then gets a grounded sequence in which the first message stays under 120 words and every touch carries a fresh reason to exist. The copy goes through a check that the skill calls the slop test before it reaches the owner.